**Does a pause let in-flight work finish?**

*My understanding was that pausing an agent on self-hosted Claude Managed Agents only blocks new sessions, so enabling automatic pause in risk detection seemed harmless.*

That understanding is mistaken: a pause stops the agent's running sessions. Automatic pause, where the server pauses an agent after a check finds three or more high-risk sessions in 24 hours, can therefore interrupt work in progress.

The recommended order is to read findings first. Let risk detection review your sessions, see what it flags for your particular agents, and then turn on automatic pause. This matters because the review can flag a session by mistake, and a paused agent stays paused until an administrator resumes it.